The Primary Owner of a Claude for Work organization can remove a member's access to the Claude for Work plan account if necessary. Claude for Work covers the Team and Enterprise plans, and the Primary Owner is the person whom the organization designates to manage members' Work accounts and all associated data. Removing access is one part of that account management role.